**Worked Example: A 1099 Package When Canva Is Not Connected**

Suppose the owner of a US business uses Anthropic's small-business plugin and says, "books are closed, now do the 1099s." That request suits the tax-season-organizer skill, which prepares material for the owner's accountant. The stored output preference is canva, but Canva is not connected.

With the connection in place, the skill would have Claude create a Canva Doc through the Canva connector as a new design named with the date, turning tables into lists. Without it, the skill calls for the visual artifact instead, and Claude is to say that the missing Canva connection is why. An unconnected Notion preference is handled the same way.

The fallback is an HTML page in the house style. It begins with the not-tax-advice line, "Prepared for review by your accountant — not tax advice." The deadline appears up top, and the 1099 count fills the lead stat tile. The assumptions table is included, and missing W-9s are shown as rows, each with a pill. The documents meant for the accountant still follow `reference/output-formats.md`.

Once the package is delivered, the skill names "close the month" (`/close-month`) as the natural next step, since it keeps the next estimate running on reconciled numbers instead of the raw register. Two nearby offers are "cash forecast" (`cash-flow-snapshot`), to confirm a tax payment clears on its due date, and "who owes me money" (`invoice-chase`), if collections need to cover it.

Assume this owner turned down `invoice-chase` earlier in the session. The skill tells Claude to skip anything already declined that session and to offer at most three, so that offer is dropped.